**What a `thinking_mismatch_allowed` record does and does not show**

`thinking_mismatch_allowed` marks a failure of the Claude API's preserved-thinking prefix check (the test that history before a replayed `thinking` block is unchanged) that was recorded without dropping anything. It appears when a request sends the `thinking-binding-controls-2026-08-01` beta header alone, sets no `prefix_mismatch_behavior`, and gets no error. The record is useful for locating history edits in production traffic. It says nothing about the cost of enforcement, since no block was removed; measuring that cost requires setting `prefix_mismatch_behavior`.